**Does Anthropic get a copy of Office agents spans?**

No second copy of the spans goes to Anthropic after an organization directs the trace data from Claude's Microsoft Office add-in to its own infrastructure. The organization's collector alone receives them. This single-destination behavior begins when a custom OpenTelemetry endpoint is configured for Office agents, something that Claude Enterprise organizations can do, as can direct-provider deployments running through Amazon Bedrock, Google Vertex AI, or a gateway.